**Turning generated HTML into clickable cards**

Color swatches, type specimens and sample UI that Claude writes for an `AskUserQuestion` option reach the browser as HTML fragments, and they need to be cleaned before they go on the page. The React client of the AskUserQuestion HTML previews demo, a Claude Agent SDK sample in TypeScript, passes each option's `preview` markup through the DOMPurify sanitizer. The result becomes the preview box of that option's card, which the user can click to choose it. Insertion of the sanitized markup is done with React's `dangerouslySetInnerHTML`.